Last spring Hana put away a Claude project about her grant application once the deadline passed. Now a new funding round has opened, and she wants to reread a conversation in which Claude helped tighten her summary. The project isn't near the top of her list, and she worries the chats are gone.

They are still there, because conversations from archived projects remain accessible. She has two places to look. Archived projects appear at the bottom of the main projects list, and they can also be opened from the archived projects tab on the Projects page at claude.ai/projects. From that tab she opens the grant project and finds the conversation she needs.